Reading across a row of Claude's multilingual benchmark to pick the "best" model is a mistake. Claude Fable 5.2 shows 99.6% in Korean and Claude Haiku 5.5 shows 97.0%, but each value is measured against that model's own English result, set at 100%. The valid comparison runs down a column, between languages for a single model, and gaps under roughly 1 percentage point count as noise. These rules apply to Anthropic's zero-shot Global-MMLU table.